**Q: So Grafana Assistant can change things in Grafana itself, not only answer questions. Have I got that right?**

You have. Grafana Assistant, the Claude-powered multi-agent assistant from Grafana Labs, has specialized tools that let it act within Grafana. Anthropic's case study names four uses of those tools: querying metrics, navigating between Grafana views, fixing problematic panels, and adjusting visual elements. For the last of these, the example given is color schemes, which the assistant can adjust across multiple panels simultaneously.